A private Claude profile does not keep the artifacts on it private. Suppose an Ultra subscriber, using the beta profile feature, keeps their profile private but adds a game they built. Other people can then open the game, copy it for themselves, and feature the copy on their own Claude profiles, possibly with a note that it's based on the original. Those copies may still exist after the creator takes the game off the profile, or after a public profile is made private. The step that makes an artifact public is adding it to the profile.